The Tunnels API, served at `/v1/tunnels` on the Claude platform, supersedes an earlier set of tunnel endpoints that belong to the Admin API. Those earlier endpoints are located at `/v1/organizations/tunnels`, and they remain available during a migration window. The newer Tunnels API is in research preview, requires the `anthropic-beta: mcp-tunnels-2026-06-22` header, and may change without a deprecation period.

```
Superseded (Admin API):  /v1/organizations/tunnels
Successor (Tunnels API): /v1/tunnels
```